Claude Code's built-in safety check for Auto mode, the mode in which Claude decides which actions need approval, steps in for Claude Desktop on 3P (third-party) until Anthropic ends that check. During that period the organization's gateway must accept the model that the check uses. By default that model is `claude-sonnet-5`.